Months ago Rafael started hooking a monitoring service up to his Claude account and never finished. Today, on his Max plan, he runs `claude mcp add --web` in Claude Code with the same address, and the command tells him to finish connecting.

That instruction means a connector, which is an MCP server added on claude.ai, already exists on his account at that address. He can sign in on the page that opens, or connect it at claude.ai/customize/connectors.

The page might not show Connect at all. If that happens while the command is still waiting, Rafael presses Enter in the terminal, which checks whether the server works without a sign-in.

To run the command he needs a claude.ai login and Claude Code v2.1.330 or later on Pro, Max, or Ultra. On Team or Enterprise the minimum is v2.1.332.